Every regional sales manager reports the same thing on Monday: last week they could adjust how Claude works in their Slack channels, and now none of them can. Since they all share one role, the helpdesk analyst suspects a change to the role and not to individual people.

The Compliance API feed at `GET /v1/compliance/activities` has two activity types for this. An RBAC (role-based access control) role can carry a list of Slack channels that its holders may configure through the delegated Claude-in-Slack channel-manage surface. When an org owner or admin sets or replaces that list, the feed records `ccr_role_channel_assignment_updated`. When an org owner or admin removes the assignment, it records `ccr_role_channel_assignment_deleted`, and the role goes back to granting zero channels.

A deleted event for the managers' role would match their symptom; an updated event could mean the list was replaced.